Anthropic's guide "Zero Trust for AI agents" describes a starting point and a goal for AI governance. Documented policies and incident response procedures give an organization a baseline to build on. As governance matures, the guide says, the goal is to move policy enforcement from periodic reviews into automated checks embedded directly in the organization's deployment pipelines.